**Placing `releaseChannel`: MDM profile or bootstrap server**

`releaseChannel`, which picks Claude Desktop's `stable` or `staggered` update channel, must be set where the device reads it. If the device has an MDM (mobile device management) profile that sets only app-behavior keys, put the key in that profile, even when a bootstrap server or the admin console is also in use. Otherwise, on a device with a bootstrap server, return the key from the server, because its response replaces the value in the profile that sets `bootstrapUrl`.